Retry behavior in the Anthropic Go SDK, left at its defaults, caps a request at three attempts: the original one and as many as two retries. For most methods, with `client.Messages.New()` as an example, a retry follows connection errors, timeouts, 408 Request Timeout, 409 Conflict, 429 Too Many Requests and 5xx server errors. Some create methods, such as `client.Beta.Agents.New()`, are an exception and get retried in fewer cases.